**Q: What does the Zoom Video SDK for Linux tell my app about mics, speakers, cameras and the network?**

`IZoomVideoSDKDelegate`, the SDK's event callback interface, has five device callbacks and four network callbacks in the Linux API reference in the partner-built Zoom plugin. The device group is `onMicSpeakerVolumeChanged`, which passes both volumes as `unsigned int`, then `onAudioDeviceStatusChanged`, `onTestMicStatusChanged`, and the argument-free `onSelectedAudioDeviceChanged()` and `onCameraListChanged()`. The network group is `onUserVideoNetworkStatusChanged`, `onProxyDetectComplete()`, `onProxySettingNotification` with a proxy setting handler, and `onSSLCertVerifiedFailNotification` with certificate info.

```cpp
// Devices
virtual void onMicSpeakerVolumeChanged(unsigned int micVolume,
                                      unsigned int speakerVolume) = 0;
virtual void onAudioDeviceStatusChanged(ZoomVideoSDKAudioDeviceType type,
                                       ZoomVideoSDKAudioDeviceStatus status) = 0;
virtual void onTestMicStatusChanged(ZoomVideoSDK_TESTMIC_STATUS status) = 0;
virtual void onSelectedAudioDeviceChanged() = 0;
virtual void onCameraListChanged() = 0;

// Network
virtual void onUserVideoNetworkStatusChanged(ZoomVideoSDKNetworkStatus status,
                                            IZoomVideoSDKUser* pUser) = 0;
virtual void onProxyDetectComplete() = 0;
virtual void onProxySettingNotification(IZoomVideoSDKProxySettingHandler* handler) = 0;
virtual void onSSLCertVerifiedFailNotification(IZoomVideoSDKSSLCertificateInfo* info) = 0;
```